What is the server's Deployment called? An on-call engineer at a school scheduling company inherited a Kubernetes install of self-hosted Claude Managed Agents and has to restore a backup, but has been guessing at names when scaling servers down. A label lookup removes the guessing. Query the `cma-server` namespace for the Deployment labeled `anthropic.com/role=server` and store its name in a shell variable:

```bash
server=$(kubectl -n cma-server get deployment -l anthropic.com/role=server -o jsonpath='{.items[*].metadata.name}')
echo "$server"
```

The `echo` shows what was found, and later restore commands refer to the Deployment as `$server`. When nothing prints, check whether `kubectl` is pointed at the intended cluster before continuing with the restore.